# Code review: pre- and post-processing around a Claude summarization call

The Python code under review comes from the Claude Cookbook summarization guide. It prepares a document, sends it to `claude-sonnet-5-5`, and extracts the reply. The prompt asks for the summary inside `<summary></summary>` tags.

```python
def clean_text(text):
    text = re.sub(r"\s+", " ", text)
    text = re.sub(r"\n\s*\d+\s*\n", "\n", text)
    return text.strip()

def prepare_for_llm(text, max_tokens=180000):
    return text[: max_tokens * 4]

response = client.messages.create(
    model="claude-sonnet-5-5",
    max_tokens=8192,
    messages=[{"role": "user", "content": prompt}],
    stop_sequences=["</summary>"],
)
summary = get_text(response).split("<summary>", 1)[-1].strip()
```

**`clean_text`.** The first pattern collapses extra whitespace, the second targets page numbers standing on their own line, and the result is stripped. Note the order: `\s+` also matches newlines, so the first substitution removes the line breaks that the page-number pattern looks for.

**`prepare_for_llm`.** Despite the parameter name, the slice measures characters. Multiplying by 4 reflects an assumed average of 4 characters per token, which makes 180000 an approximate ceiling. Callers should know that text after the cutoff is dropped and cannot appear in the summary.

**No handling of `</summary>`.** This is not an omission. The stop sequence ends generation once the summary is finished and trims the closing tag, so nothing remains to remove at the end.

**The `split` call.** `get_text` is a helper that concatenates the text blocks of the response. Splitting once on `<summary>` and taking the last piece throws away the opening tag together with anything written before it. The final `strip()` leaves only the summary.